The background for a product designer's project is scattered. Notes sit in one tool, team discussion in another, tasks in a third and the designs in a fourth. She is tired of pasting pieces of each into a chat before she can ask anything useful.

Claude can be connected to such tools instead. Anthropic's November 20, 2025 article on the Claude apps named Notion, Canva, Slack, Linear and Figma, and added "and more," so those five are examples and not the full list. The purpose Anthropic gave has two parts: a connection lets Claude pull in context, and it lets Claude take action directly. With the tools her team uses connected, the designer can have Claude draw the background from them and act in them.